**Review notes on a draft summary of Anthropic's credentials**

A colleague drafted three sentences describing Anthropic's compliance credentials. Each one contains an error, and the corrections follow.

*Draft sentence 1:* "All Claude products, from Claude Free to the Anthropic API, are described by the same credentials list."

This overstates the scope. The list in the Anthropic Privacy Center is given for commercial products such as Claude for Work and the Anthropic API. Consumer products such as Claude Free, Pro and Max are handled separately, and so is Claude Code when it is used by accounts from those plans.

*Draft sentence 2:* "Anthropic is HIPAA certified."

The wording should match what Anthropic actually states. For its commercial products, Anthropic offers a HIPAA-ready configuration, and a BAA is available.

*Draft sentence 3:* "ISO 27001:2022 covers AI management, and ISO/IEC 42001:2023 covers information security."

The subjects are swapped. Information Security Management belongs to ISO 27001:2022, and AI Management Systems belongs to ISO/IEC 42001:2023. Anthropic maintains both for its commercial products.

*Corrected summary:* "For commercial products such as Claude for Work and the Anthropic API, Anthropic maintains a HIPAA-ready configuration (BAA available), ISO 27001:2022 (Information Security Management), ISO/IEC 42001:2023 (AI Management Systems), and SOC 2 Type I & Type II. Consumer products such as Claude Free, Pro and Max are covered separately."